**"Messages from your other sessions" and "Dialog expiry" in `/config`**

"Messages from your other sessions" is a row in Claude Code's `/config` menu that sets what happens to inbound cross-session messages, meaning messages arriving from the user's other sessions. The choices are to accept, hold or refuse them. Claude Code 2.1.232 (August 13, 2026) added this row together with a second `/config` row named "Dialog expiry".